**No reasoning text in a Claude Opus 5 or Claude Sonnet 5 response**

A developer calling Claude Opus 5 or Claude Sonnet 5 through Amazon Bedrock may find no reasoning text in the response, even though adaptive thinking is on by default for these models. That is expected, because current models like these leave the reasoning out until a request asks for it. The way to ask is to give the thinking configuration a `display` value of `summarized`, as this Python example does:

```python
additional_model_fields["thinking"] = {
    "type": "adaptive",
    "display": "summarized"
}
```